**Browser preview mode for Zoom Apps**

Browser preview mode is a fallback pattern from the Zoom plugin's Zoom Apps SDK Debugging Guide for testing a Zoom App's UI outside Zoom. The app imports `zoomSdk` from `@zoom/appssdk` and calls `zoomSdk.config` in a try block. Success means the app is running in Zoom; a thrown error sends control to the catch block, which starts the preview. There, `initBrowserPreview` renders the UI with mock meeting and user data.

```javascript
import zoomSdk from '@zoom/appssdk';

let isInZoom = false;

async function init() {
  try {
    const config = await zoomSdk.config({
      capabilities: ['getMeetingContext', 'getUserContext'],
      version: '0.16'
    });
    isInZoom = true;
    initZoomApp(config);
  } catch (error) {
    isInZoom = false;
    initBrowserPreview();
  }
}
```